Suppose you are partway through a task in the Claude Code CLI and want to test another approach while keeping your current line of work available. You need a second copy of the conversation to continue in, with the first one left untouched so that you can return to it. Claude Code does this by branching the session, through `/branch` or the `--fork-session` flag. If your goal is instead to step back to an earlier point inside one session, checkpointing is the feature that handles it.